A financial-research assistant logs no failed requests, yet its maintainer suspects that earlier reasoning is going missing partway through long conversations. An empty error log doesn't settle the question.

On Claude API models with preserved thinking, such as `claude-fable-5-2`, reasoning can be lost with no error in five ways:

* `prefix_mismatch_behavior` set to `"drop_block"`, which drops invalid thinking blocks
* a batch item
* a model switch
* a move to another account
* code that sends no thinking back

Sending the beta header `anthropic-beta: thinking-binding-controls-2026-08-01` makes the first four visible, because each leaves an entry in the response's `input_transformations` array. The fifth leaves no entry, even with the header. To detect it, the maintainer inspects the outgoing requests and checks that they hold `thinking` blocks.